Claude Code's startup notice for Model Context Protocol (MCP) authentication, shown when configured servers need sign-in, announces each server one time. At later launches that server is left out of the count. It returns to the count only after it has connected and needs sign-in again. The `/mcp` command is unaffected by this rule and still lists every server that needs sign-in.